Writing a short note for her department, an operations manager at a design agency wants a number. Colleagues have asked whether the AI assistant in their Slack channels has actually improved at telling when its input is wanted, and she would rather not guess.

Anthropic gave a figure in its Claude changelog on August 13, 2026. According to Anthropic, the beta update to Claude Tag for Team and Enterprise accounts made it about 30% better at knowing when to respond and when to stay quiet. The change behind it is that Claude Tag stopped judging each Slack message on its own and now uses context from across the entire channel, its memory, and standing instructions.

In her note, she should call the figure approximate, attribute it to Anthropic, and say that it covers both choices, replying and staying silent.